**Can Claude make a sales battlecard look like our brand?**

Yes. Upload a screenshot of your website or of your sales materials, and Claude can match the battlecard, the competitor reference sheet your reps use on calls, to your brand's colors and fonts.

You only need this if on-brand styling matters to you. The screenshot is about appearance, while the card's content comes from other context: details on your product, competitor and sales scenarios, your CRM deals and web research. Add the image to the conversation in which you ask Claude to build the battlecard, and mention that you want the colors and fonts matched.